**Individual contributor and orchestrator: two founder roles compared**

In its May 14, 2026 article introducing "The founder's playbook: Building an AI-native startup," Anthropic contrasted two versions of the startup founder's job. It said that the role is shifting from individual contributor to orchestrator.

The individual contributor is the role that Anthropic described founders as moving away from. The orchestrator is the role they are moving toward, and according to Anthropic the shift lets founders focus on the work that only they can do.

Anthropic set this contrast within a wider statement that AI is reshaping how startups get built, and it cited three patterns. Production applications were being shipped by founders with no prior experience of writing code. Revenue was arriving before those founders scaled headcount. Their most tedious workflows were being automated with tools that they built themselves.

One part of the playbook deals directly with founder attention. For Launch, the third of its four stages (Idea, MVP, Launch, and Scale), it includes an operating system in which agentic workflows take the place of founder attention.

The readers Anthropic had in mind are founders choosing how to architect a company around AI from day one. The best practices were also written for the early operators who help them reach that point.